**What does Anthropic consider the biggest change that AI brings to startups? I'd have guessed speed.**

"The founder's playbook: Building an AI-native startup" does discuss speed, but it reserves its strongest label for something else. Anthropic calls unblocking non-technical founders with subject matter expertise the most revolutionary result of AI as central infrastructure. The reasoning concerns who gets to start companies. When the founding pool expands beyond people with engineering backgrounds, the playbook argues, the result is startups built by people with radically different lived experiences. Those founders solve real problems that the traditional tech-founder pipeline never prioritized, or perhaps never even noticed.